**Q: Say I've drafted bull, base and bear cases with Anthropic's earnings-preview skill. Am I right that it wants me to check them against what options are pricing in?**

Correct. The earnings-preview skill, part of the `anthropics/financial-services` repository on GitHub, says that the options-implied move, the stock move reflected in options prices, tells you what the market expects, and it advises comparing that move with your scenarios. It offers a second check as well: historical earnings reactions help calibrate expectations. To find them, the skill suggests this search, with the company's name in place of the brackets:

```
[company] earnings reaction history
```

The implied move also appears in the trading setup of the skill's one-page preview, alongside recent stock performance.